While adding a Claude-powered helper to a warehouse inventory service written in Go, a developer pastes in a tool definition and the compiler reports that `toolrunner` is undefined. The file imports only the main SDK package.

The tool runner in the Anthropic Go SDK, a beta feature that runs the tool use loop automatically, spans two packages, and both need importing:

```go
import (
    "github.com/anthropics/anthropic-sdk-go/v2"
    "github.com/anthropics/anthropic-sdk-go/v2/toolrunner"
)
```

The first path supplies the `anthropic` package, home of types such as `anthropic.BetaTool` and `anthropic.BetaToolRunnerParams`. The second supplies `toolrunner`, which contains `toolrunner.NewBetaToolFromJSONSchema` for creating tools. Both paths include `/v2`. Standard library packages are imported as usual, and `context` will be among them, since tool handlers take a `context.Context` and `RunToCompletion` is called with one.